**Experienced with CDN caches, new to Claude's. When the exact prefix isn't cached, will the API notice which earlier parts of my prompt stay stable and serve those?**

Only if a previous request wrote an entry there. For a read, Claude prompt caching computes the hash of the prefix at your `cache_control` breakpoint and looks for a matching entry. Without a match, it steps backward a block at a time and tests the prefix hash at each earlier position, up to 20 positions. That lookback is a search for prior writes. It doesn't detect unchanging content behind the breakpoint, and it doesn't cache such content for you. Text that has been identical across a thousand requests still won't be read from cache unless a breakpoint once wrote an entry at that position.